Before adding anything to Claude, a candle maker with a busy Etsy shop wants to know which chores a bulk editing tool would actually take over. His list includes prices, tags, postage and fixing mistakes.

The Bulk Edit Listings for Etsy plugin in the Claude marketplace includes six skills, each covering one kind of task:

- `bulk-edit-attributes` sets category, colour, occasion or holiday.
- `bulk-edit-prices` changes prices by percentage or to one fixed price.
- `bulk-edit-tags` adds tags, clears all tags or sets materials.
- `change-shipping-profile` moves listings to another delivery profile.
- `schedule-bulk-edit` plans price, tag or attribute changes for a chosen day and time.
- `undo-bulk-edit` puts back old prices, tags or materials.

Every chore on the candle maker's list matches at least one of these six skills.